**Q: I figured I'd join the Zoom meeting first and hook up my event handlers once I'm in. That's the normal sequence for the React Native Meeting SDK, isn't it?**

That order doesn't match the lifecycle in the Meeting SDK React Native runbook from Claude's partner-built Zoom plugin. Handlers are registered at the very beginning, together with initialization. The sequence it gives is:

1. Initialize the SDK and register event handlers.
2. Authenticate the SDK session or token.
3. Join or start the meeting or webinar, using credentials appropriate to the user's role.
4. Handle in-meeting events along with network and media state updates.

Joining is therefore the third step, and it follows both handler registration and authentication.